A custom user is needed when a team wants to hand issues to Claude by assignment inside a private organization repository. Such repositories restrict issue assignment to members of the organization, and since Claude isn't a member, @claude cannot be chosen as the assignee. Public repositories should not run into this. The guidance comes from the FAQ for the Claude Code GitHub Action, which lives in the anthropics/claude-code-action repository.